# Reading usage figures on a Claude plugin's page

On Team and Enterprise plans, the page for a Claude plugin (a bundle of skills, MCP connectors, commands and agents) reports how much the organization uses it. Three figures appear, and they differ in what they count and in the period they cover.

**Adoption** counts people: how many members of the organization used the plugin in the last 30 days. It updates daily. Usage from older versions of Claude Code and the desktop app may not be counted, so the figure can be lower than the true number of users.

**Activity** counts runs over the same 30-day window. A plugin with an Adoption of 4 and an Activity of 120 was used by four counted people, with 120 runs recorded during the period.

**You** counts only your own runs and looks back further, over 90 days. It appears when you open the plugin from your own list. Because its window is three times as long, it isn't simply your share of Activity.

Some plugin pages have a **Skills** tab. Where it exists, it shows runs in the last 30 days for each skill.

How a plugin reached you affects whether the organization figures appear. For a plugin you made, the page shows the figures for its published copy, provided that copy is live in your organization. For a plugin that another member shared with you, the page doesn't show them. A shared plugin sits in your list of plugins for as long as that person shares it. Some shares arrive turned on, while others stay off until you open the plugin and turn it on.